The sign-off file `./out/signoff-<batch>.xlsx` is written during the audit of LP (limited partner) statements by Anthropic's Statement Auditor managed-agent template, found in anthropics/financial-services. Producing it falls to the tier labelled the Write-holder, whose tools are `Read`, `Write` and `Edit`. That tier runs without any connector and is isolated from the untrusted documents, namely the generated statements. Its name in the template is `flagger`.